Okta advertises the location of its key set as `jwks_uri` inside the `.well-known/openid-configuration` document, and Anthropic can follow that pointer to fetch the JWKS itself. A team registering an Okta custom authorization server as a federation issuer for Claude API Workload Identity Federation supplies a name and the server URL, then requests this behavior through the `jwks` field:

```json
{
  "name": "okta-prod",
  "issuer_url": "https://acme.okta.com/oauth2/aus1a2b3c4d5e6f7g8h9",
  "jwks": { "type": "discovery" }
}
```

The `type` value that selects it is `discovery`.